`meeting_summary:read` is a classic Zoom OAuth scope described as "View your meeting summaries", and its only associated API is Get a meeting or webinar summary. The admin version, `meeting_summary:read:admin`, is described as "View all user meeting summaries". It includes the same Get API and adds List an account's meeting or webinar summaries. The classic scopes reference in the Zoom plugin for Claude, based on Zoom's developer docs, lists one API for the first scope and two for the second.